`Name@Example.com` matches a Claude account registered as `name@example.com`, since capitalization is disregarded. `name+test@example.com` does not match it, because everything other than case has to be identical. Ask each person for the precise address on their Claude account before adding them, and plan for no more than 10 people in total. Both limits apply to the **Test users** list, which decides who can sign in while a Sign in with Claude OAuth app (beta) is in testing.